The log from an esports match-recap writer's GitHub Actions job is puzzling: the keyless setup relies only on environment variables, and `terraform apply` doesn't succeed.

The cause is token reuse. `terraform apply` opens two connections, one for planning and one for applying. By default, the Claude API accepts a given GitHub Actions identity token a single time. With the federation environment variables, the Anthropic Terraform provider's second connection lacks a saved access token, and the command fails.

A federation profile fixes this, because it saves the access token that the second connection needs. The job writes the identity token to a file, stores a profile naming the rule, service account, organization, and token file as `configs/<name>.json` in the configuration directory, and sets `ANTHROPIC_PROFILE` to `<name>`.